**Q: My understanding is that the initiating-coverage skill checks both the Excel model and the valuation work item by item before charting. Correct?**

Yes. The Task 4 (Chart Generation) input checklist in the initiating-coverage skill, from Anthropic's anthropics/financial-services repository, covers both and maps each item to charts.

In the Task 2 financial model Excel file, it verifies revenue by product (chart 03), revenue by geography (04), historical and projected financials (02, 10, 11, 12), Bull/Base/Bear scenario analysis (14) and operating metrics (13).

In the Task 3 valuation, which is added to the model as tabs, it verifies a discounted cash flow (DCF) sensitivity matrix (28), DCF calculation details (29), comparable companies data (30, 31) and valuation ranges (32).